Moving a key-registration request between platforms changes where it is sent and how it is authenticated, while the body can stay as it is. The Claude API example uses `api.anthropic.com` with a Bearer API key. Claude Platform on AWS uses `aws-external-anthropic.$AWS_REGION.api.aws` with SigV4 plus an extra `anthropic-workspace-id` header. Google Cloud (Anthropic managed) uses `claude.googleapis.com` with a gcloud access token. The JSON, the suffix `/v1/organizations/external_keys` and `anthropic-version: 2026-10-21` match across these three Create External Key examples.